**What silence implies and what the evidence supports**

The skills in Anthropic's Claude for Manufacturing plugin share a guidance file called "Absent is not zero, and stale is not current." It describes a recurring error in which an empty field, an unmatched row, an undelivered file or a stopped export is read as a fact about the plant instead of a fact about the data. The answer that results is wrong in the direction that hides the problem, and because it looks clean and confident, nothing about it seems to need checking. The table compares the tempting reading of several gaps with what the guidance asks a skill to report.

| Gap | Tempting reading | What the skill is told to do |
|---|---|---|
| The "open maintenance work orders" line is missing | "no open maintenance" | Say every time whether there is none or whether "we could not see it" |
| A value is zero or blank | The quantity is really zero | Decide which is plausible, since most systems conflate zero and absent |
| There are no prior records to check | "no recurrence" | Report "no searchable history available" |
| A problem appears on a new part or process | It is an isolated one-off | State that there is nothing to recur against |
| No lot is recorded or no operation is stamped | The suspect scope can stay narrow | Widen the suspect scope and explain why it had to widen |

On the second row, the guidance accepts that a part with genuinely zero production is possible, but it says a field that the customer never populated is far more common. On the third, it observes that silence makes a much stronger claim than the evidence supports. The last row applies a firm prohibition: scope is never narrowed to make a number look better.